**Question:** I thought the ICD-10 connector in Claude was only for billers checking codes before claims go out. I audit charts after the fact. Is there anything in it for me?

**Answer:** Yes. Pre-submission checks are one use, but Clinical Documentation Improvement and Audit is another. In that scenario, CDI (Clinical Documentation Improvement) specialists and auditors use Claude to review whether documentation is specific enough and whether the assigned codes are appropriate. The connector covers the 2026 edition of ICD-10-CM diagnosis codes and ICD-10-PCS inpatient procedure codes, so both sides of a record can be reviewed. Typical audit requests include pulling the breast cancer code hierarchy, comparing diabetic retinopathy codes by severity, listing the codes in category E08, and reviewing gastrointestinal resection procedures by body system.